For handling the creatives in a streaming TV campaign, Claude can call `prepare_creative_upload` and `upload_creative`, along with `list_creatives` and `get_creative_details`. Metrics, the activity log and business rules are covered by `query_metrics`, `get_activity_log` and `get_business_rules`. TV inventory, locations and the help center correspond to `list_tv_inventory`, `search_locations` and `search_help_center`. Every one of these tools is part of the Vibe.co connection listed on the Claude marketplace.